**Allowing a site together with its subdomains**

Covering `example.com` and all its subdomains takes one entry on a Claude Managed Agents (beta) web tool and two in the environment. On the tool, `example.com` in `allowed_domains` already includes every subdomain. The environment is stricter: a bare `example.com` leaves out `www.example.com`, and the wildcard `*.example.com` leaves out the bare domain. An agent that needs the whole set requires both `example.com` and `*.example.com` in `allowed_hosts`. In any other case, exact hosts belong in that list.